**`terraform import` for `anthropic_beta_external_storage`**

The `anthropic_beta_external_storage` resource in the Anthropic Terraform provider supports import. Running `terraform import` with the resource address and the External Storage ID brings existing storage into the resource. Terraform doesn't activate storage that it imports, whereas a create does activate it, which is when Anthropic checks the bucket.

```shell
terraform import anthropic_beta_external_storage.example_beta_external_storage '<external_storage_id>'
```